`response.usage` shows how a Claude API response interacted with the prompt cache. Alongside `input_tokens` and `output_tokens`, it reports `cache_read_input_tokens` and `cache_creation_input_tokens`. The Claude Cookbook speculative prompt caching example (May 15, 2025, Anthropic Python SDK) prints all four after a query, reading the two cache fields with `getattr` and a fallback of `'---'`.

```python
print(response.usage.input_tokens)
print(response.usage.output_tokens)
print(getattr(response.usage, 'cache_read_input_tokens', '---'))
print(getattr(response.usage, 'cache_creation_input_tokens', '---'))
```